**Q: It seems simplest to let each analyst install whichever Claude plugins they like. Is that what Anthropic suggests?**

It suggests the opposite. In the scale phase of its Claude adoption roadmap for financial firms, Anthropic recommends provisioning plugins at the admin level rather than letting individuals install them ad hoc. Three reasons are given. Admin-provisioned plugins bring consistency across teams. They put security controls in place from the first user. They also give the firm a single place to push updates when it improves a workflow. In the roadmap, this distribution happens through admin-managed plugin marketplaces.